Claude's Compliance API can work alongside an organization's existing OpenTelemetry export. Anthropic stated this on August 11, 2026, when it extended the API's coverage to Claude Cowork and Claude Code sessions. Organizations that already export OpenTelemetry data can keep that export running, and the Compliance API requires no infrastructure on the organization's side.